**Q: I submitted a batch of Claude requests earlier and saved its ID. How can I look up where it stands now?**

Call `retrieve` with that ID and read `processing_status` on the object you get back. This is how the Claude Cookbook's batch processing tutorial (October 8, 2024) checks a batch in the Message Batches API, using the beta namespace of Anthropic's Python SDK:

```python
import anthropic

client = anthropic.Anthropic()

batch_id = "msgbatch_01GgqTz9XzriGNHzTSGZsJJ8"  # use your own batch ID
batch = client.beta.messages.batches.retrieve(batch_id)
print(batch.processing_status)
```

In the tutorial's run, this field showed `in_progress` while the four requests were being processed and `ended` afterward. Each call reports the batch's current state, so the tutorial repeats `client.beta.messages.batches.retrieve(batch_id)` to follow progress.